**Required vs. optional fields on an Agent Skill entry?** *Claude Messages API. I'm writing a request validator.*

Each entry has two required fields and one optional field. `type` and `skill_id` must be present. `version` may be left out; include it to pin the Skill to a specific version.

The entries form a list named `skills`, and that list sits inside the request's `container` parameter. In Python, an entry with all three fields looks like this:

```python
container={
    "skills": [{"type": "anthropic", "skill_id": "pptx", "version": "latest"}]
}
```

One rule set covers both Anthropic's pre-built Skills and your custom Skills, because the structure is identical. A request that uses Skills also needs the code execution tool in `tools`, which is worth validating too.